Teams whose Claude support chatbot depends on extensive context often want cheaper API usage without giving up speed or correctness. For systems with such context requirements, one technique has been shown to improve all three measures, cutting API costs, shortening response times and raising accuracy. That technique is Retrieval Augmented Generation (RAG), in which the application dynamically fetches the information that a given query needs.